**Q: We want to send about 400 MB of support transcripts to Claude as one batch. Will that go through?**

Not as a single batch. The Message Batches API limits a batch to 256 MB of total request size or 100,000 requests, whichever is reached first. Going over the size limit might get you a 413 `request_too_large` error.

Divide the transcripts into multiple batches, each no larger than 256 MB. For 400 MB that means at least two. Splitting is worth considering for any very large dataset, since several smaller batches are easier to manage than one huge one. Check the total request size of each piece before you submit it.